Suppose a deploy of `acme/web-gateway` has failed and a colleague should look into it with Claude Code from their phone, starting in the Plan permission mode. One link can bring up the Claude mobile app's new-session page with that repository chosen, Plan mode switched on, and the request waiting in the prompt box for review before sending. That link combines `repo`, `mode`, and `q` on `https://claude.ai/code/new`:

```text
https://claude.ai/code/new?repo=acme/web-gateway&mode=plan&q=Find%20why%20the%20deploy%20failed
```

Plan mode is applied only when the iOS or Android app handles the link, because the browser fallback disregards `mode`.